Breaking another site's terms of service, or leaving new accounts and records on it, is possible for a Claude Managed Agents (beta) agent, and it would be doing so on the developer's behalf. The `bash` tool can send any request: data posts, form submissions, API calls and scripts that alter external data. A plain URL fetch is enough to change data on some sites. These are risks of setting a cloud environment's networking to `unrestricted`.